Members of a community choir got the same rehearsal email twice. The scheduling app's agent had been running one long script that rebuilt the season calendar and mailed every member along the way.

The app uses self-hosted Claude Managed Agents on Kubernetes, and the behavior is the same on Docker Compose. A sandbox stops after about 1 hour, even mid-turn, and the turn continues in a new sandbox. The tool call that was interrupted runs again from the start, which is how the emails repeated. There is one exception: if the client approved that tool call, it returns an error instead of running again, so the app should be ready for that error.

Two habits suit long turns. The agent should upload its work or run `git push` as it goes. It should also avoid commands that cause harm if they run twice, such as a script that emails the whole list unconditionally.